**Q: GrowSurf plugin for Claude: does it help with installation on mobile apps too, or only websites?**

It covers mobile as well. The GrowSurf plugin in the Claude marketplace, which is for building and managing GrowSurf referral and affiliate programs, offers installation guidance for three platforms: web, iOS, and Android. A team with a website and apps on both mobile systems would therefore find all of its platforms named. The listing's wording is "Get installation guidance for web, iOS, and Android," so what it promises is guidance on installing, and those three are the platforms it mentions.